The Claude Haiku 5.5 sub-agent assigned to Apple's Q2 FY2023 PDF, in the sample output of the Claude Cookbook recipe "Using Haiku as a sub-agent" (published March 13, 2024), reported a limit of its input. It noted that the PDF contained only condensed consolidated financial statements and no Management's Discussion and Analysis (MD&A), the commentary that typically explains why sales changed. Management's qualitative factors were, in its words, "not available in this document", so it built its key-contributor analysis from the reported figures.